**Q: An auth failure knocked out several eval cases before our Claude app answered anything. We've always counted those as misses. Is that fair to the variant being tested?**

A: No, those cases don't measure the variant. When a Claude API eval hill-climb (`/claude-api hillclimb`) sorts failures by root cause, a case that errored before the model produced a scorable output goes in the "harness / infra" bucket. The harness is the code that runs the eval, and the typical causes are auth failures, timeouts, rate limits and environment setup. Editing the content you're tuning does nothing for them. Fix the harness, and until it is fixed, exclude the errored cases from the denominator. If 10 of 100 cases errored, for example, compute the score over the 90 that produced output.